Turning on **Export and import between computers** in Claude for Government isn't enough for every kind of Claude Desktop data to move to a new computer. Four kinds need a second admin switch:

- Local MCP servers need **Let members add their own connectors**.
- Plugins need **Let members add their own plugins**.
- Scheduled tasks need **Scheduled tasks**.
- Skills need **Let members create skills**.